The federation environment variables (`ANTHROPIC_FEDERATION_RULE_ID`, `ANTHROPIC_ORGANIZATION_ID` and `ANTHROPIC_IDENTITY_TOKEN` or `ANTHROPIC_IDENTITY_TOKEN_FILE`) configure Workload Identity Federation and sit fourth in the Anthropic SDK's credential order:

1. Constructor argument (API key, access token or credentials)
2. `ANTHROPIC_API_KEY` or `ANTHROPIC_AUTH_TOKEN`
3. `ANTHROPIC_PROFILE`
4. Federation environment variables
5. Active profile

The SDK works down this list and stops at the first entry that yields a credential. Only the active profile ranks below the federation variables.